Ivo Assistant is the route through which the Ivo plugin for Claude creates AI-field definitions and extracts missing field values. This work is limited to the contract rooms that the user can access. Fields that already have an answer are skipped, and the plugin does not edit or delete contracts or any field definitions that already exist.